**Same models, but is the tool identical?**

Priya writes onboarding guides for the engineers at an online grocery. The company is moving its Claude Code usage onto AWS billing, and she plans to reuse last year's guide unchanged because the models are the same.

She should review it first. Claude Platform on AWS is the Anthropic-operated Claude API with AWS authentication, IAM access control, and AWS Marketplace billing, and it offers the same models and API features as the Claude API. That parity describes the API. Claude Code itself is another matter: some of its features are unavailable or work differently on Claude Platform on AWS.

Before republishing, Priya compares each feature her guide teaches against Claude Code's feature availability matrix and its list of features that need feature-flag fetching. She then revises any steps that don't hold on this provider.